A prospect list for a small business can fail in two ways: the owner never calls anyone on it, or the list does the owner actual harm. Oversized lists, guessed email addresses, invented buying signals, unapproved CRM writes and dead companies are among the causes. Anthropic documents these failure modes in `gotchas.md`, a reference file for lead-finder, the prospect-list skill in its Small Business plugin. The plugin lives in the anthropics/knowledge-work-plugins repository on GitHub.